**Claude Managed Agents through curl, the `ant` CLI and the SDKs**

The launch-your-agent skill, published in the GitHub repository anthropics/launch-your-agent, includes a file named cma-api.md. It collects command shapes for the Claude Managed Agents (CMA) API, taken from platform.claude.com/docs/en/managed-agents/* as read on 2026-06-14 and refreshed on 2026-09-21. The shapes added in that refresh were copied from the docs and had not been run yet. The file ranks the live docs above itself: when a call fails on a field name, the instruction is to check, adapt and retry once.

According to cma-api.md, two equivalent surfaces drive the API. One is the `ant` command-line tool, installed with `brew install anthropics/tap/ant`. The other is curl. The Python and TypeScript SDKs mirror both exactly, in the form `client.beta.<resource>.<verb>`.

Calls made with curl share a base URL and four headers. The key is created at platform.claude.com under API keys.

```bash
BASE=https://api.anthropic.com/v1
H=(-H "x-api-key: $ANTHROPIC_API_KEY" -H "anthropic-version: 2023-06-01" \
   -H "anthropic-beta: managed-agents-2026-04-01" -H "content-type: application/json")
```

An early call lists the available models with `GET /v1/models`:

```bash
curl -sS "$BASE/models" "${H[@]:0:4}" | jq -r '.data[].id'
```

From that list, the skill has Claude pick the newest Opus-class model by default. Sonnet-class is the alternative when speed or run cost matters more, as with high-frequency runs, latency-sensitive paths, or a founder who asks for something cheaper or faster.

Operations on an existing agent hang off the same base. `GET $BASE/agents/$AGENT_ID/versions` returns the agent's versions, and `POST $BASE/agents/$AGENT_ID/archive` archives the agent.